**From downloaded FASTQ files to an nf-core input file**

Once a GEO study's FASTQ files are on disk, the next step is a samplesheet, the file handed to an nf-core pipeline through `--input`. In the nextflow-development skill of Anthropic's bio-research plugin, the only required option for building it is the FASTQ directory (`-f/--fastq-dir`). Without `-o/--output` the file is written as samplesheet.csv, and without `-p/--pipeline` the target pipeline is detected automatically. The command that does this is `sra_geo_fetch.py samplesheet`:

```bash
python scripts/sra_geo_fetch.py samplesheet GSE110004 \
    --fastq-dir ./fastq \
    -o samplesheet.csv
```